A maintainer has two complaints in mind. A running agent needs a directory it cannot write to, and she doubts that a permission removed last month will stay gone.

In the openshell-policy reference (anthropics/claude-quickstarts), only network rules change mid-session, by OpenShell's design. OpenShell fixes filesystem rules when a sandbox starts, so the directory change goes into `base.yaml` and needs a new signature.

Four things carry what was learned from one session to the next:

- a `policy.yaml` for each profile, or kind of agent;
- the ledger of decisions and grants;
- promotion with session ids generalized, where `promote` turns accepted changes into the seed for the next run;
- `revoked.txt`, so that what `shrink` removes as unused stays removed.

The last item answers her second doubt.